**Questions and answers on scaling a large Claude Code plugin**

These answers come from `enterprise-devops`, the made-up plugin that forms the advanced example of the plugin-structure skill in plugin-dev, within Anthropic's claude-plugins-official repository. The example names five scaling considerations: performance, organization, maintainability, flexibility and security.

*What addresses performance?*
Separate MCP servers, which the example lists as the way to support parallel operations.

*How does a plugin stay organized as it grows?*
Through multi-level directories. Commands are grouped by function into CI, monitoring and admin. Agents are divided by role, with orchestration agents apart from specialized ones. Skills come with references, examples and scripts.

*Where does maintainability come from?*
Shared libraries reduce duplication. Reusable code lives in `lib/`, where core utilities cover logging, config and auth, and utils cover retry and validation. A third group integrates external services: Slack for notifications, PagerDuty for alerts and Datadog for metrics.

*What makes the plugin flexible?*
Environment configs enable customization. The `config/` directory holds settings for each environment along with deployment templates meant for reuse.

*How is security handled at scale?*
With layered security hooks and validation. Hooks are actions attached to events, and the example assigns security work to several of them at different moments. Permissions are validated when a session starts, secrets are scanned for before writes, and configuration is audited on completion.

*Which parts of the plugin tree do these answers point to?*
MCP servers are under `servers/`, shared code under `lib/`, environment settings under `config/`, and hook definitions in `hooks/hooks.json`.